**Q: Am I right that listing Zoom recordings and fetching a recording's resource need different scopes over MCP?**

You're right, going by what the partner-built Zoom plugin for Claude (anthropics/knowledge-work-plugins) reports from testing in its MCP error reference. When the token lacked the needed scope, the error for `recordings_list` named `cloud_recording:read:list_user_recordings` or its admin/master variants. The error for `get_recording_resource` named a different scope, `cloud_recording:read:content`. The two tools therefore reported separate missing permissions, and a token that can list recordings may still fail when it tries to retrieve recording content.